Someone at a bike-share startup tidied the Kubernetes manifests and trimmed a definition down to its name and handler. Afterward, an agent's sandbox pod showed up on a node that also hosts the ride-booking service.

The trimmed file was the `runc` RuntimeClass for self-hosted Claude Managed Agents. A RuntimeClass selects both the runtime and the nodes for sandbox pods, and its `scheduling` block has to stay. Without that block, sandboxes can run beside the cluster's other workloads. This matters under `runc`, the standard container runtime, because agents' commands share the node's kernel and a kernel flaw can expose every pod on the node.

The class definition in `runc.yaml` must include this block:

```yaml
scheduling:
  nodeSelector:
    cma.anthropic.com/sandbox-node: "true"
  tolerations:
    - key: cma.anthropic.com/sandbox-node
      operator: Equal
      value: "true"
      effect: NoSchedule
```

It matches the label and taint placed on the nodes reserved for sandboxes.